# Questions and Answers on the PHP `#[Constrained]` Attribute

Structured outputs is a stable Claude API feature that makes a response follow a JSON schema. The Claude PHP SDK builds that schema from a class, and `#[Constrained]` adds rules to the class's properties.

**Where does the attribute come from, and how is it written?**
Import `Anthropic\Lib\Attributes\Constrained`, place the attribute above a property, and pass named arguments:

```php
#[Constrained(description: 'Age in years', minimum: 0, maximum: 150)]
public int $age;
```

**Do all of the arguments reach the API as schema rules?**
No. Five of them are sent in the schema and enforced by the API: `description`, `format`, `const`, `itemClass` and `minItems`. The value of `minItems` can only be 0 or 1.

**What happens to numeric bounds and string lengths?**
`minimum`, `maximum`, `multipleOf`, `minLength` and `maxLength` are validated by the SDK. It strips each one from the schema that it sends, appends it to the field's description, and checks the response against it afterwards.

**Can one attribute mix both kinds?**
Yes. In the `$age` property above, `description` belongs to the API-enforced group, while `minimum: 0` and `maximum: 150` belong to the SDK-validated group.

**How do I ask for an email address?**
Use the `format` argument on a string property:

```php
#[Constrained(format: 'email')]
public string $email;
```

Because `format` travels in the schema, the API enforces it.

**Is a length limit on that same string enforced the same way?**
It is not. Adding `maxLength` to `$email` would leave `format` with the API and give the length check to the SDK, which runs it once the response arrives.